**Context is filling up, but I'm not done with this task**

*My Claude Code session is getting long. A friend said to run `/clear`, but I'm still in the middle of the same job. Is that right?*

For your situation, `/compact` is the better fit. It frees context by summarizing the conversation so far, and you carry on in that same conversation. `/clear` would start a new conversation with empty context.

The syntax is `/compact [instructions]`. The instructions are optional and tell Claude Code what the summary should focus on:

```
/compact focus on the schema changes and the failing tests
```

Run `/compact` on its own if you have no particular focus in mind.